Bling MCP, a Model Context Protocol (MCP) connector in the Claude marketplace, links a Bling ERP account to Claude. According to its listing, a user can then query, manage and automate retail and online operations by making requests in natural language. The listing adds that this works "without writing a single line of code."